`otlp_endpoint_change` is an optional field on the `org_office_agents_otlp_settings_updated` activity, which the Claude Compliance API (`GET /v1/compliance/activities`) returns for updates to Office agents OpenTelemetry monitoring export settings. It is `"set"` when an export endpoint is saved where there was none, `"changed"` when a saved endpoint is replaced by a different value, and `"cleared"` when a saved endpoint is removed. The value `"unspecified"` is also possible. The field is null if the update did not modify the endpoint, and the endpoint value is never included.